**Listing a memory store with a gcloud token**

A token from `gcloud auth application-default print-access-token` can authorize a request for a memory store's contents, given a Google Cloud project, a workspace ID and the store's ID:

```bash
curl https://claude.googleapis.com/v1/projects/$ANTHROPIC_GOOGLE_CLOUD_PROJECT/locations/global/workspaces/$ANTHROPIC_GOOGLE_CLOUD_WORKSPACE_ID/invoke/v1/memory_stores/$MEMORY_STORE_ID/memories \
    -H 'anthropic-version: 2026-10-21' \
    -H 'anthropic-beta: agent-memory-2026-07-22' \
    -H "Authorization: Bearer $(gcloud auth application-default print-access-token)"
```

Here the workspace ID is part of the URL path, ahead of `/invoke`. The command calls Claude's beta List Memories endpoint on Google Cloud (Anthropic managed).